Priya leads a team that maintains a hospital scheduling app. She keeps pasting the same house rules into pull request comments by hand, because the team's automated reviewer looks only for bugs that would break production.

The reviewer is Code Review for Claude Code, which analyzes GitHub pull requests and posts findings as inline comments. It's available on Team and Enterprise plans, but not for organizations with zero data retention enabled. By default it focuses on correctness rather than formatting preferences or missing test coverage.

Priya can widen that focus with two files that Code Review reads from the repository: `CLAUDE.md` and `REVIEW.md`. Both are additive, so whatever she writes in them is checked on top of the default correctness checks. She commits her house rules to those files, and the search for production bugs continues as before.